**Fusion connector rules for path C2**

Path C2 of the rfq-to-quote skill in Claude for Manufacturing builds a model from a drawing in Fusion. The skill tells Claude to read `design-space-explore/reference/cad-adapter.md` first and lists the rules that matter most:

- Every script defines `run(context)` and prints what it needs back.
- Inspection calls are `readOnly: true`.
- Each call stays under about 25 seconds.
- The Design workspace is active on every call.
- Fusion is open with the document active, since there is no file-only path.